The Franklin Templeton Funds and Insights connector, a plugin in the Claude marketplace, works through two tools. Their names are `get_ft_query_funds` and `get_ft_search_insights`, and both are read-only. Together they give access to public Franklin Templeton fund information, fund document links and published investment insights.